An indie game studio generates item descriptions by calling Claude from the terminal. Some developers got Anthropic's command-line tool through Homebrew, while the build machine uses a downloaded release. The tools lead wants everyone on the newer API revision and wonders whether the onboarding guide needs new install instructions.

For these two routes it does not. Version 2.0.0 of the `ant` CLI is the first to use Claude API version `2026-10-21`, and both its Homebrew command and its release downloads stay the same as before. The studio upgrades each installation to 2.0.0 by the route it already uses.

The install method that does change is `go install`, whose path now includes `/v2`, as in `github.com/anthropics/anthropic-cli/v2/cmd/ant@latest`. Beyond installing, the studio should update its scripts for the breaking changes in `2026-10-21` and for the changes that CLI 2.0.0 needs, then test before rollout.